A backend engineer's AI feature has become expensive to run and slow to respond, and he wants evidence that both problems can shrink together without worse answers. Notion's experience with prompt caching on Claude is one reported case. Anthropic's Notion case study says that, on the infrastructure side, prompt caching reduced Notion's costs by 90% and its latency, the wait for a response, by up to 85%. The latency number is a ceiling, stated as "up to," and both figures are Notion's own results. On quality, Notion co-founder Simon Last said: "Prompt caching makes Notion AI faster and cheaper, all while maintaining quality." He added that this enables Notion to create a more responsive user experience for its customers.